**`preserved_messages`: what the filter keeps and removes**

`preserved_messages`, in the Python pattern for keeping recent turns through threshold compaction (Claude API beta, `compact-2026-01-12`), holds the turns reinserted after the `compaction` block. Text and tool blocks pass through unchanged. The assistant turn loses its `thinking` and `redacted_thinking` blocks, and is dropped if nothing remains.

```python
preserved_messages = [
    {
        **message,
        "content": [
            block
            for block in message["content"]
            if block.type not in ("thinking", "redacted_thinking")
        ],
    }
    if message["role"] == "assistant"
    else message
    for message in messages[-3:]
]
preserved_messages = [
    message for message in preserved_messages if message["content"]
]
```